The subpoena-triage skill in the litigation-legal plugin of Anthropic's claude-for-legal repository does not draft the final objections letter in response to a subpoena. Its product is the objections framework, a table that lists each objection with its legal basis, what it applies to and its strength. The user and outside counsel write the letter itself. The skill file mentions a dedicated objections-draft skill only as a future item.